The design team at a fitness studio has drawn branded screens for live classes, and the one engineer on the Android app is eager to build them around Zoom meetings. She wonders what her first milestone should be.

According to the Android Meeting SDK reference in the Zoom plugin for Claude (`skills/meeting-sdk/references/android.md` in Anthropic's knowledge-work-plugins repository), the opening step is a basic check: "Verify you can join a meeting with default UI first." This line heads the reference's practical guidance.

Following it, she integrates the Meeting SDK, leaves the default user interface in place, and confirms that the app joins a meeting. The branded screens come after that. Implementing custom UI versus default UI is one of the common forum questions that the same reference lists.